The overnight job on Amara's chat server project has ended, and she wants to find its results. She also heard it might have written code changes that close off unused entry points, and she hopes to merge them before today's release.

She ran `/claude-security:attack-surface-analysis`, the command of the Claude Security plugin for Claude Code that examines what an attacker can reach and proposes changes to shrink it. The report is in the folder where she started Claude Code:

```text
CLAUDE-SECURITY-<timestamp>/CLAUDE-SECURITY-RESULTS.md
```

Patches may or may not exist. If the analysis wrote any, the file `attack-surface-patches/PATCHES.md` beside the report describes them, so Amara looks there to learn what each one changes.

Merging straight away would be premature. Both the findings and the patches of an attack surface analysis should be treated as untested until she checks them herself.